# A Claude Code session blocked by an unreadable organization policy

A session that can't run a turn because the organization's policy was unreadable is a matter for the organization's administrator. Pass the error along to that person. Claude Code describes the condition in one line: `Your organization's policy could not be read, so this session cannot run a turn.` Forwarding it to the administrator is the fix whether you saw it in the CLI, in the Desktop app or in a cloud session.